Lawyers and non-lawyers using Anthropic's ip-legal plugin get different headers in their practice profiles: privileged/work-product for a lawyer, research-notes for someone who is not one. Only one of the two is supposed to appear. Claude is instructed to read the role from `## Who's using this` and place the matching header under `## Outputs`. The cold-start-interview skill in the claude-for-legal repository calls this the role-conditional work-product header.